**Q: Yesterday a zero data retention customer's status read `active`, and today it's `pending`. I'd treat anything short of `rejected` as harmless. Am I missing cases?**

You're missing two, and yours is one of them. For a marked zero data retention (ZDR) customer on Claude Platform, stop ZDR when `programs.efs.status` is `pending` after it was `active`.

The second case looks healthier than it is: the status is `active`, but the `data_retention_exemption` feature stays `inactive` for more than a few minutes. Stop ZDR there as well, and keep the customer's mark, because removing it ends their Enterprise Frontier Safeguards (EFS) approval.

In both cases, stopping ZDR means moving the customer's requests for models under your platform's ZDR terms to 30-day retention.